**Could I run `helm install` for the Claude Enterprise MCP tunnel now and sort out my own server certificate afterward?**

Reverse that order: with "Your own server certificate", the certificates are created and checked before you deploy. Once you've created the certificate authority (CA) and issued `tls.crt` and `tls.key` from it, add the CA to the tunnel with an Owner. Next, check the server certificate, and stop there unless the check passes.

After a pass, replace the `certificates` block in `values.yaml`:

```yaml
certificates:
  serverCertSecret: tunnel-tls
```

Then create the Secret from the directory that holds the certificate and its key:

```bash
kubectl -n mcp-tunnel create secret generic tunnel-tls \
  --from-file=tls.crt --from-file=tls.key
```